An engineering manager, Helen, is tired of security write-ups that call code "very complex" without saying how complex. She cannot compare two such paths.

Step 5 of the early reachability audit, in the attack-surface-analysis skill of the Claude Security plugin for Claude Code, tells Claude to record each item's sensitivity properties and complexity as numbers, not adjectives. A path is "complexity 41 across 212 lines with 9 allocation sites", not "very complex".

Three further rules apply. Claude names how each measure was taken. Where a measure does not fit the language or format, Claude records n/a instead of inventing a number; allocation and pointer arithmetic counts, for instance, are defined for memory-unsafe languages. Counting is done by reading, with the text tools that the skill's SKILL.md allows, and no complexity tool is run.